**Primary endpoints in efficacy trials (NIH/FDA clinical protocol template)**

`FDA-Clinical-Protocol-Template.md`, part of the clinical-trial-protocol skill in Anthropic's anthropics/healthcare repository, sets a standard for trials designed to establish efficacy. In such a trial, the template says, "a primary endpoint should measure a clinically meaningful therapeutic effect or should have demonstrated ability to predict clinical benefit." The instruction appears in the Justification for Endpoints column of the Primary row, next to the request to explain briefly why the endpoint was chosen.